**Four kinds of work in PocketSmith Complete Access, compared**

PocketSmith Complete Access is a connector that lets Claude work with a user's live data in PocketSmith, a personal finance software. Among the uses that PocketSmith describes for it are four that differ in their aim: finding, interpreting, budgeting and tidying.

**Finding** deals with what is in the records. The user searches, filters and categorizes transactions in plain language, checks balances and investigates patterns across all accounts. Reviewing categories, labels and saved searches belongs here too.

**Interpreting** asks what the records mean. PocketSmith frames this as going beyond "what did I spend?", and says the connector uncovers unusual merchant and timing patterns and shows what spending reveals about the user's priorities. Two of its sample questions are "what changed our net worth most this year?" and "why does my cash flow dip next month?"

**Budgeting** is about keeping a budget in check. With the connector, a user can review budget performance, analyze spending trends across periods and find recurring expenses. Monthly reviews and financial health snapshots are accessible as well.

**Tidying** concerns the upkeep of the data itself. The tasks are categorizing transactions, creating new category rules, managing files and syncing bank feeds.

Categorizing transactions is the one task that PocketSmith names under two of these aims. It appears both as part of understanding one's money and as part of keeping things tidy.